The MCP Server Evaluation Guide in Anthropic's mcp-builder skill (anthropics/skills repository) says answers are verified by direct string comparison. Each answer should be a single verifiable value, such as a user ID or name, channel ID or name, URL, title, numerical quantity, timestamp, boolean, email address, file name or multiple-choice answer. It must not require special formatting or complex, structured output. When an answer could be written in many formats, the question has to specify one. The guide's examples are "Use YYYY/MM/DD.", "Respond True or False." and "Answer A, B, C, or D and nothing else."